**Question:** Our legal-tech stack doesn't touch AWS at all. Can we still fine-tune Claude on our own summaries, say straight from our Anthropic API account?

**Answer:** Not at present. Fine-tuning, meaning retraining Claude on a custom dataset so that it adapts to your use case, is currently available only through Amazon Bedrock. A team that wants a fine-tuned Claude for legal summarization therefore has to run that work on Bedrock. For more detail, AWS published a launch blog post about fine-tuning Claude 3 Haiku in Amazon Bedrock: https://aws.amazon.com/blogs/machine-learning/fine-tune-anthropics-claude-3-haiku-in-amazon-bedrock-to-boost-model-accuracy-and-quality/